**Reading a raw response body after upgrading `anthropic` to 1.x**

Getting the text or content out of a raw response takes a method call in version 1.x of the `anthropic` Python SDK. Where 0.x code read `.text`, write `.text()`, and where it read `.content`, write `.read()`. Async code adds `await` in front of both, and also in front of `json()` and `parse()`. Leftover `LegacyAPIResponse` annotations need replacing too. These edits apply to the objects returned through `.with_raw_response`, called `response` here:

```python
# 1.x, sync
body = response.read()

# 1.x, async
body = await response.read()
data = await response.json()
```